Which fields are worth storing? A developer at a boat builder is designing a small lookup table for a service that labels claude.ai projects with hull order codes, and wants to keep only what later calls use.

The service works with project tags, a Claude Enterprise beta. Listing tag keys (the reporting categories) through the Admin API returns `project_tag_key` objects, and three of their fields matter in later tasks:

- `key`, such as `cost_code`, is the name sent when setting or removing a project's tags.
- `id`, such as `tkey_011CApj74oBi3YEPAowfXi4W`, is sent when adding a value to the tag key's list.
- `allow_any_value` tells which values a project can take: `false` allows only those on the list, and `true` allows any valid value except archived ones.

The table gets three columns, since naming a tag and extending its list use different identifiers.